A QA tester has just found a broken sign-in screen and wants to file it on the team's board without leaving the terminal. His connection is working, but he doesn't know what syntax to use.

With the Asana plugin connected, requests in Claude Code are written in ordinary language. The plugin's README offers an example that fits his case: "Create an Asana task in the Backend project titled 'Fix login bug' assigned to me."

Its other examples show the range of requests:

- "list my Asana workspaces"
- "show my assigned tasks."
- "What are my Asana tasks due this week?"
- "Search Asana for projects about onboarding."

These requests go through Asana's V2 MCP server, so they depend on the one-time setup being complete, with `asana` listed as connected when he runs `/mcp`.